**Our connector is listed in Claude's Connectors Directory, and our MCP App declares `https://*.example.com`. Which subdomains will actually load in the iframe?**

That depends on how your wildcard entry in `frameDomains` compares with the origins that your directory listing allows.

When the listing allows the same wildcard, or a wider one, your entry matches every host below `example.com`. When the listing is narrower, your entry matches only those listed origins that fall within the wildcard. If the listing allows just `https://editor.example.com`, for instance, that is the one origin your wildcard matches.

All of this assumes a Verified listing, which has to allow each origin. Under a Community listing, Claude blocks the origin.